**I've worked with plenty of APIs, so I figure Zoom has one request cap and I can hard-code a throttle just under it. Is that safe?**

Not according to the Zoom plugin's `build-zoom-rest-api-app` skill, which warns against assuming a single global rate-limit rule for the Zoom REST API. Limits can vary by endpoint, and they may be enforced at the account, app or user level. The skill gives three pieces of advice. Treat your quotas as potentially shared across the account. Implement backoff, meaning that your client waits before it retries. Monitor the rate-limit headers in Zoom's responses, for example `X-RateLimit-Remaining`, so that your code responds to what the API reports and does not rely on one assumed number.